Two freelancers compare notes after their in-browser demos, a gardening planner and a greeting-card writer, are both refused by the Claude API with a 401. Both messages open with `CORS requests are not allowed for this Organization`, but they finish differently, and the pair want to know what each ending says.

The ending identifies the kind of setting that is blocking requests sent directly from a browser:

- `because of custom retention settings` appears only for data retention arrangements, such as zero data retention (ZDR).
- `because of its settings` appears for every other setting that blocks browser requests.

Reading the second ending as a sign of ZDR would therefore be a mistake. In both cases the credential is not the problem, and the browser request can't be altered to get through. Each freelancer has to send the request from their own back end.